**I changed the effort level in settings.json. I assumed my Claude Code background sessions lock in their effort when they start, so is the edit pointless for them?**

That depends on where a session got its effort. If the effort came from your settings, meaning the `effortLevel` key or a `modelSettings` entry, Claude Code reads those settings again every time it starts a process for that session. Your edit therefore reaches sessions you send to the background with `←` or `/bg`, and it also applies when the supervisor (the process that hosts background sessions) later restarts them. The rereading doesn't apply when you set effort with the `--effort` flag or the `/effort` command; that choice persists across restarts instead. Background sessions belong to agent view, a research preview feature.